Before concluding that a Design canvas can't be written to, Claude should load the second tool that reading and writing canvas data may need. Creating the canvas takes only the lesson title and the Design type, and it is left out altogether when none of the lesson's documents became Design pages. Once the canvas exists, the instructions the Design type returns govern how its data is written and how each artboard, meaning each printed page, is formatted. This sequence is set out in `rendering/claude-artifact.md` of Anthropic's `k12-lesson-plan-creation` skill (repository anthropics/k12-teacher-skills).